Every January a product owner at a telecom promises to fix the ageing customer website, and every year the developers are needed elsewhere. Capitec had the same pattern with internet banking. Anthropic's customer case study explains that for an app-first bank, internet banking is a second digital channel, and each year the South African bank resolved to fix it and never found the people. Capitec eventually prioritized the rebuild and made it one of the six AI experiments that it chose on entering 2026. One condition was attached: a single engineer would rebuild it with Claude Code. The reason was that the bank wanted to learn what one person and a coding agent could do together. The build reached staff pilot in four months.